**No permission field does not mean yes**

Tomás maintains a bot that issues store credit through a function on his own server. One request from the agent shows no permission decision at all, and his code treats "nothing said" as "go ahead".

That default is unsafe in Claude Managed Agents (beta). The `evaluated_permission` field on an `agent.custom_tool_use` event can be missing, for example on events recorded before custom tools carried a permission policy. A missing value decides nothing, and the server may in fact have refused the call.

Tomás should hold such a call until a `session.status_idle` event names its id in `stop_reason.event_ids`, and run the tool only then. That idle event might take a long time, and it might never come. If it never does, the tool stays unrun. When `evaluated_permission` is present, the opposite holds and he should not wait for an idle event.